Cheaper and faster requests follow from sending smaller prompts to the Claude API, and a prompt holding only the most relevant content lets Claude concentrate on that content. A method that selects a few chunks of text per question can also handle very large documents and more than one document. These four gains are the benefits of Retrieval Augmented Generation (RAG), which chunks documents and includes only the relevant pieces.